**Q: Fetching one Zoom meeting is cheaper, rate-limit-wise, than listing meetings. Do I have that right?**

You do. Zoom assigns endpoints to rate-limit categories, and the rate-limits reference in the Zoom Plugin, a partner-built Claude plugin in Anthropic's knowledge-work-plugins repository, puts Get A Meeting in Light and List Meetings in Medium, which has lower limits. Its examples for three categories are:

- **Light:** Add Meeting Registrant, Get A Meeting, Get Meeting Recordings, Update A Meeting and Delete Meeting Recordings.
- **Medium:** Create Meeting, Get Past Meeting Participants, List All Recordings, List Meetings and List Webinars.
- **Heavy:** Get Daily Usage Report and List Devices.

Recordings show the same split, since Get Meeting Recordings is Light and List All Recordings is Medium. Creating a meeting is Medium, although updating one is Light.